A validation check in a music lyrics search service started rejecting every new vector. It expects 1024 numbers, but since the developer requested the most compact, one-bit-per-value format from Voyage AI, each response holds a list of only 128 integers.

Nothing is missing. Voyage AI is the third-party embeddings provider behind the search that feeds Claude (Anthropic has no embedding model), and on supported models its `output_dtype` values `binary` and `ubinary` return bit-packed data. Each embedding value is quantized to a single bit, and those bits are packed into 8-bit integers, so the list length is 1/8 of the embedding's actual dimension: 1024 / 8 = 128.

The check should expect the dimension divided by eight and the right integer type. With `ubinary` the integers are `uint8`. With `binary` they are `int8`, produced by the offset binary method.